Grace wants the cause of overnight build failures analyzed before she arrives at work. So far her workaround has been to leave her laptop plugged in and awake all night, which fails whenever she takes it home in her bag.

Cloud scheduled tasks in Claude Code solve this. They run in the cloud, so they keep going even when her computer is off. A teammate might know them by their former name, routines. Besides running on a timetable, cloud scheduled tasks can trigger on API calls or on GitHub events. Grace can create one from the web, from the Desktop app, or from the Claude Code CLI by running:

```
/schedule
```